**What's the `next(...)` expression with an empty string at the end doing in Anthropic's Python ticket classifier? Generators still confuse me.**

It finds Claude's written answer among the content blocks of the Messages API response:

```python
summary_and_intent = next(
    (block.text for block in message.content if block.type == "text"), ""
)
```

Read it from the inside out. The part in parentheses walks through `message.content` and keeps only blocks whose `type` is `"text"`. Python's `next()` takes the first one that passes and yields its `text`. The `""` is the fallback: when the response has no `text` block, `summary_and_intent` becomes an empty string. The answer is therefore selected by block type and not by position in the list. That string is what the classifier later searches for the ticket's summary and its intent, the category label.